**Q: I was going to tell Claude to extract every name it sees, since more nodes means a better graph. Is that how the Cookbook prompts it?**

No. The extraction prompt in the Claude Cookbook guide "Knowledge graph construction with Claude" asks only for central entities and skips incidental mentions. It wraps the text in `<document>` tags, requests short verb-phrase predicates (the labels on relations), and requires each relation to join two extracted entities:

```python
EXTRACTION_PROMPT = """Extract a knowledge graph from the document below.
<document>
{text}
</document>
Guidelines:
- Extract only entities that are central to what this document is about — skip incidental mentions.
- For each entity, write a one-sentence description grounded in this document. These descriptions are used later to disambiguate entities with similar names.
- Predicates should be short verb phrases ("commanded", "launched from", "part of").
- Every relation must connect two entities you extracted."""
```